# Default Mounts and Modes for Deployment Resources in the Anthropic Terraform Provider

In Claude Managed Agents, a deployment is a configured instance of an agent, bound to an environment, credentials, initial events and an optional schedule. The Anthropic Terraform provider, which is in public beta, reads a deployment through the `anthropic_beta_deployment` data source. Its `resources` attribute lists what is attached to the sessions created from the deployment. An entry can describe a file, a GitHub repository or a memory store, and each kind has documented defaults.

A file entry, `resources.file`, has two read-only attributes. `file_id` names a file that was uploaded earlier, and `mount_path` says where that file appears in the container. The default location is `/mnt/session/uploads/<file_id>`, so the file's own ID forms the last part of the path.

Repository entries, `resources.github_repository`, expose three read-only attributes: `url`, the repository's GitHub URL, along with `checkout` and `mount_path`. The default path here is built from the repository's name rather than from an ID: `/workspace/<repo-name>`.

The `checkout` attribute identifies which branch or commit is checked out, and it falls back to the repository's default branch. Two nested attributes express the choice. `branch` holds a `name`, the branch name, while `commit` holds a `sha`, which is the full commit SHA.

For a memory store, the default concerns permissions. `resources.memory_store.access` takes one of two values, `read_write` or `read_only`, and the default is `read_write`. With `read_only`, the store is mounted as a read-only filesystem.

The four defaults are therefore `/mnt/session/uploads/<file_id>` for a file's path, `/workspace/<repo-name>` for a repository's path, the default branch for a checkout, and `read_write` for memory store access.